**Changing the Sentry triage agent**

Modifying the agent in Anthropic's Sentry triage example takes two steps in the claude-quickstarts version of Sentry × Claude Managed Agents. First, edit the YAML under `agents/sentry-triage/`. Second, run the setup script again; that same run also pins the deployment to the new agent version. The old `update_agent.py` script from the claude-cookbooks version is gone, and the command to use now is this one:

```sh
./agents/setup.sh
```